**No API errors after migrating to Claude Sonnet 5.6, but my parser breaks**

*We ran Claude Sonnet 5.5 with thinking off. I moved to adaptive thinking on 5.6 and requests succeed, yet the code that reads the first content block as the answer now misbehaves. Did I miss something?*

The request is fixed, but the response handling isn't. A Claude Sonnet 5.6 response can begin with `thinking` blocks, so the first block isn't necessarily the answer. The Claude API reports no error for this, which is why thinking-off code can fail quietly. Update your reader to handle leading `thinking` blocks.

Review your output cap too, since thinking counts toward `max_tokens`. That parameter is `maxTokens` in the Java and PHP SDKs and `MaxTokens` in the C# and Go SDKs.